**Which Java package has the Agent SDK classes?**

*A coworker told me the Agent SDK ships inside the Java SDK for Claude. I've looked through the `com.anthropic` packages and can't spot it. What am I missing?*

You aren't missing anything: your coworker is mistaken, because the Agent SDK is not yet available for Java. The Java SDK covers two things. One is the Claude API itself, which you reach through calls such as `client.messages()` and `client.beta().messages()`. The other is tool use with annotated classes, which is in beta. If your aim is to let Claude call your own Java code, that annotated-class tool use is the part of the Java SDK to look at, keeping its beta status in mind.